`rule_id` is the field that ties together the Activity Feed events about one Claude Tag domain entry. It appears on `ccr_agent_proxy_rule_created` and `ccr_agent_proxy_rule_updated`, which each describe the entry as it stands after a change. Because one event shows only the result, you find the difference by comparing it with the previous event that has the same `rule_id`. This applies to changes made in claude.ai and to those made through the beta Claude Tag API, which only Claude Enterprise organizations can use.